**Exercises with solutions: how far the full hill-climb viewer reaches**

These problems concern reporting in the claude-api skill's `/claude-api hillclimb` loop, where `build-report.mjs` is the full viewer and `build-report-lite.mjs` is the lite builder. Each flow keeps its files in `.claude/hillclimb/<flow>/`.

**Exercise 1.** A round has finished normally. List what must be generated so that the report builder has input.

*Solution.* Nothing further is needed. The builder consumes the files that the round has just written: `summary.json`, `results.jsonl`, `traces/` and `change.*`.

**Exercise 2.** Four flows (`search`, `summarize`, `route` and `draft`) are running in parallel. Give the command that produces one entry page for all their reports.

*Solution.* Use the full viewer's `--index` flag on the parent directory. It writes an `index.html` that links to the report of every child flow.

```bash
node shared/evals/report/build-report.mjs --index .claude/hillclimb/
```

The script path is relative to the skill's base directory and needs that prefix when run from a project.

**Exercise 3.** A fifth team has an eval run directory laid out in a different shape. Name the three jobs of the code that lets the full viewer display it, and say where that code goes.

*Solution.* The code is a small adapter, typically a few dozen lines, written to the skill's report schema. It assembles `Turn[]` from the raw content blocks, computes `RepResult.perf` from `usage`, and declares the metrics. It is handed to `render()` directly.

**Exercise 4.** Which of the techniques above work when only the lite builder is on disk?

*Solution.* Only the first. The `--index` flag, the adapter route and the `--check` flag are all full-viewer features.